Ravi administers his company's Claude apps gateway and has just edited the policy for the mobile team's group. A developer who has kept Claude Code open since morning reports that nothing has changed ten minutes later.

For sessions signed in to the gateway through `/login`, the Claude Code CLI applies the gateway policy at the managed settings tier when it starts. After that it picks up changes on each hourly poll, so a session that is already running sees Ravi's edit at its next poll rather than immediately.

Some changes are outside the poll and apply only at the next launch. If Ravi's edit is one of those, waiting won't help, and the developer has to start Claude Code again. These rules cover `/login` sessions; the embedded sessions that Claude Desktop launches get their policy through a separate delivery path.